An `invalid_request_error` follows when a Claude API request puts `strict: true`, `input_examples`, a code execution caller in `allowed_callers`, or an entry-level `defer_loading` on a client toolset entry. Deferral has to be configured for each member under `configs`, identically for every enabled member. A prompt-cache breakpoint goes the other way: on the entry, never in a member's settings.

```json
{
  "type": "browser_toolset_20260801",
  "configs": { "javascript_exec": { "enabled": true } },
  "cache_control": { "type": "ephemeral" }
}
```

These rules govern the browser use toolset shown here and the computer use toolset, `computer_toolset_20260801`, both of which allow only `["direct"]` as callers.